**Checks to run on each pending call after rejoining**

Before answering a call in a paused Claude Managed Agents (beta) session you've reconnected to, ask three things. Has the call's session thread terminated? If so, skip it. Does the thread contain a result for the call, either `user.custom_tool_result` or `agent.tool_result`, that didn't come from you? Skip that one too. Did you already confirm it? Only the session's events can tell you, because an approved call continues to show `ask` in its `evaluated_permission` field.